**Finding a stable user identifier and group membership in a Claude Desktop caller's token**

To decide who may receive a configuration, a Claude Desktop bootstrap server (the organization's HTTPS endpoint for per-user settings) needs a stable per-user identifier or a group or role claim. In Microsoft Entra ID tokens, the directory object ID is in `oid`, app roles are in `roles`, and `groups` is the alternative. Okta identifies the user with `uid` or `sub` and exposes `groups` through a custom claim rule. A generic OIDC provider names its group claim in its own way and identifies the user with `sub`.